**Decision guide: connector or Skill in Claude for M365?**

Claude for Excel, PowerPoint, Word, and Outlook, together called the Claude for M365 add-ins, can be extended in two ways. Choose by asking what Claude is missing: outside information calls for a connector, and a reusable recipe for a task calls for a Skill.

| Your need | What fits |
|---|---|
| Context from an external tool, beyond the open file or email | A connector |
| Financial data from outside your workbook or deck | A financial data connector; S&P Global, LSEG, and Daloopa are common ones |
| An external tool that your organization has set up for its own use | A custom connector your organization has enabled; custom connectors can introduce security risks |
| A task recipe you can reuse | A Skill |
| A particular Skill on demand in PowerPoint | Type `/` in the sidebar and select one, such as `/deck-check` |

**Confirm your sign-in method first.** The table describes the add-ins when you sign in with your Claude account directly. The choices differ when you connect through a third-party platform such as Amazon Bedrock, Google Cloud Vertex AI, Microsoft Foundry, or an LLM gateway:

- Your connectors are the MCP servers that your admin configures.
- Skills from your Claude settings aren't available, although built-in skills, admin-provided skills, and skills you upload are.